One block from a WG Member, a sustained contributor with demonstrated expertise, is enough to move a Model Context Protocol (MCP) working group's proposal out of the lazy consensus period, where silence counts as consent. Without a block, a request has the same effect, provided it comes from one of the group's Leads or from at least three WG Members. In each of these cases the working group holds a formal vote.